The team behind a museum exhibit planner is moving its agent to a different cloud and has not yet picked which. Their agent pauses for a curator's approval before certain tool calls, and they need that behavior to survive the move.

The pauses come from permission policies in Claude Managed Agents, which control which tool calls can run. They are available in beta, for all models, on four platforms: the Claude API, Claude Platform on AWS, Claude Models on Google Cloud (Anthropic managed), and Amazon Bedrock.

Amazon Bedrock differs in its defaults. There, an agent toolset or MCP toolset sent with no policy gets `auto`, where the server decides to allow, deny or ask, or `always_ask` where `auto` isn't available. In the Claude API, the agent toolset defaults to `always_allow` and MCP toolsets to `always_ask`. Setting each policy explicitly avoids relying on either default.